# Worked example: one server entry from creation to removal in the MCP Inspector CLI

This example follows a single entry through the MCP Inspector's catalog, the file of named servers that the Inspector can select by name. The server is a stdio server started with `node build/index.js`, and it needs an `API_KEY` environment variable.

**Step 1: save the entry.** Supply the target, the `-e` value, the method and the name to store it under:

```bash
mcp-inspector --cli node build/index.js -e API_KEY=secret --method servers/add --server my-server
```

With a method such as `tools/list`, `node build/index.js` would be the command to spawn. Under `servers/add` it is only a description of the entry being saved, so no connection is made. A `--server-url` is read the same way when the entry is for a remote server.

**Step 2: change it.** The `servers/edit` method can replace the target, the `-e` values, `--cwd`, `--header` or `--protocol-era`. It can also turn on `--dpop`, which sender-constrains the server's tokens, or give the entry a new name. A rename puts the current name in `--server` and the new one in `--rename`:

```bash
mcp-inspector --cli --method servers/edit --server my-server --rename my-renamed-server
```

**Step 3: delete it.** Use the new name. The entry's stored secrets are removed along with it:

```bash
mcp-inspector --cli --method servers/remove --server my-renamed-server
```

The commands in steps 1 and 2 are refused when the Inspector's secret store is in memory, since secrets kept there would be lost at the end of the run. All three steps act on the writable catalog and are refused with `--config`.